`json_response=True` disables streaming for POST request responses on a Model Context Protocol (MCP) server that uses the StreamableHTTP transport. It is set on the Python `FastMCP` constructor:

```python
mcp = FastMCP(json_response=True)
```

Instead of receiving multiple SSE (Server-Sent Events) messages while a tool executes, the client gets only the final tool result as plain JSON. No intermediate progress messages and no log statements are delivered during execution.